**`tool_result` block (Claude API, Python SDK)**

A `tool_result` block delivers the output of a tool to Claude. It sits inside the `content` list of a message whose role is `"user"`. Its `tool_use_id` is the `id` of the `tool_use` block in which Claude requested the tool, and its `content` holds the output, serialized here with `json.dumps`. The example below comes from a Claude Sonnet 5.5 weather-tool workflow.

```python
tool_block = [b for b in response.content if b.type == "tool_use"][0]

tool_result_turn = {
    "role": "user",
    "content": [
        {
            "type": "tool_result",
            "tool_use_id": tool_block.id,
            "content": json.dumps(tool_result),
        }
    ],
}
```